Ingrid juggles several projects that all prefer port 3000, and she has been editing port numbers by hand whenever two collide.

A dev server previewed in the Claude Desktop Code tab should take its port from the `PORT` environment variable. That variable carries the assigned port, so a server that reads it listens wherever Claude placed it. If the port is given as a flag, Claude handles that as well: when it moves the server to a different port, it rewrites a `--port` or `-p` value in `runtimeArgs`, the command's argument list in `.claude/launch.json`, to match.

Ingrid changes her servers to read `PORT` and sets `"autoPort": true` on their entries, so Claude finds a free port whenever 3000 is taken.